**Q: lastminute.com on Claude: the flight and hotel data is live, right?**

Yes, according to lastminute.com's listing in the Claude marketplace. The listing says the integration gives access to real-time flight and hotel data directly through Claude for travel planning. It also advertises three features for working with that data: instant price comparisons, flexible filters and intelligent recommendations. The flight, hotel and dynamic package search behind this is described as powered by lastminute.com, where a dynamic package means a flight combined with a hotel. These descriptions are the listing's own claims, and the listing doesn't say which filters are available or how the recommendations are produced.